Marco, a QA engineer, always wants his reporting plugin present while he tries out whichever experimental plugin a colleague hands him that day. He worries that naming one on the command line will replace the one his environment already supplies.

In Claude Code the two sources add together. Each absolute path listed in the `CLAUDE_CODE_PLUGIN_DIRS` environment variable loads the same way a `--plugin-dir` path does, for that single session. Those plugins load in addition to any passed with the flag. With the reporting plugin's path in the variable, Marco starts the session like this:

```bash
claude --plugin-dir ./other-plugin.zip
```

Both plugins are then available. The variable requires Claude Code v2.1.280 or later and can't be set from project or local settings. If managed settings turn off the variable and the flag, neither method works.